**Picking the right deployment path for Claude Desktop on 3P**

Who runs the service and who sells it determine how Claude Desktop on 3P (third-party inference) is deployed. If Google manages the service, the organization is on Google Cloud's Agent Platform (formerly Vertex AI) and follows the Agent Platform deployment. If the organization buys from Anthropic directly, it follows the Claude API deployment. When Anthropic operates the API and billing goes through Google Cloud, the option is Claude Models on Google Cloud (Anthropic managed), which is distinct from both.